# Community Accountability at Prosper Global

Humanitarian organizations are expected to give the people they serve a way to speak back, and community feedback mechanisms are a baseline across the sector. Prosper Global, a large humanitarian organization based in North America that runs more than 200 programs across 30+ countries, meets this expectation through CARM, its Community Accountability Reporting Mechanism. A Claude for Nonprofits case study describes how Claude helps CARM teams translate, tag, and grade the feedback they receive.

CARM is open to program participants and to the people who live around them. They use it to ask questions, offer suggestions, or report that something has gone wrong, which includes safeguarding concerns and complaints about staff conduct. Reports come in through hotlines, forms, help desks, and in-person conversations, very often in one of dozens of local languages, among them Burmese, Ukrainian, Spanish, and French.

Before Claude, each report required a chain of manual work. Someone transcribed it, translated it, read it, assigned a theme, graded its severity against the organization's guidance, and routed it for action. Three strains resulted. Teams received more feedback than they could process quickly, local dialects were hard to translate and respond to, and two people could give the same case different grades.

Most reports are ordinary program feedback, but some are serious. Nayid Orozco, AI Solutions and Delivery Manager at Prosper Global, said that when a serious report sits unread or is logged as routine, the organization has let down someone who took a risk to speak up and may have left a protection issue unaddressed. In his words, "Speed and correct severity grading are the difference between a mechanism that protects people and one that just collects forms."